**New to AWS: where does my Anthropic API key go when I create an `AnthropicBedrock` client?**

The `AnthropicBedrock` client authenticates to Amazon Bedrock with AWS credentials, and you have two ways to supply them. One is to hand the keys to the constructor: `aws_access_key` and `aws_secret_key` in Python, `awsAccessKey` and `awsSecretKey` in TypeScript. The other is to omit them and rely on the default AWS credential providers, such as `~/.aws/credentials` or the `AWS_ACCESS_KEY_ID` and `AWS_SECRET_ACCESS_KEY` environment variables.

Temporary credentials come with a session token, which you pass alongside the keys as `aws_session_token` (Python) or `awsSessionToken` (TypeScript):

```typescript
import AnthropicBedrock from "@anthropic-ai/bedrock-sdk";

const client = new AnthropicBedrock({
  awsAccessKey: "<access key>",
  awsSecretKey: "<secret key>",
  awsSessionToken: "<session_token>",
  awsRegion: "us-west-2"
});
```